Duplicate objects are the risk when a create request is repeated after an ambiguous failure. If the server returns an error or the connection drops, the object may have been made anyway. Avoiding those duplicates is why most creates go unretried in these two cases when you manage Claude Platform resources with the Anthropic Terraform provider.